`sessions.events.list` takes a session ID and lets Ruby code poll the events of a Claude Managed Agents session (beta). Calling `auto_paging_each` on its result handles pagination and yields the events to a block one at a time. Each event has a `type`, which is a Symbol in the Ruby SDK, and an `id`. The loop below prints both.

```ruby
client.beta.sessions.events.list(session.id).auto_paging_each do |event|
  puts "#{event.type}: #{event.id}"
end
```